**How Claude for M365 shares time with Office**

Claude for M365 carries out its work inside the Office app where the file is open, such as Excel, PowerPoint, or Word. The app does the reading, writing, and recalculating, so the weight of the file matters. Very large ranges, many shapes, or heavy formulas can slow the app down or make it stop responding. Any heavy task in Office can have that effect, whether Claude is involved or not.

Office runs one step at a time. A step is a unit of work such as a recalculation, a large read, or a big slide edit. Claude sends a step to Office and waits for Office to finish it. During that time Office is busy, and other actions can stall as well.

Claude does not wait indefinitely. The wait limit depends on the kind of step:

| Kind of step | Wait limit |
| - | - |
| A step where Claude runs code | 90 seconds |
| Other steps, such as writing cells, on the desktop | 5 minutes |
| Other steps, such as writing cells, on the web | 2 minutes |
| A Word text edit | 30 seconds |

A heavy step or edit can reach its limit, and Claude then reports a timeout. The timeout ends only Claude's wait. Office continues the step it already started. The Stop control behaves the same way: it releases Claude from waiting, but it does not cancel work that Office has begun. After a timeout, the correct sequence is to let Office respond again, save the file, and ask Claude for a smaller step.